**Defining urgency and layout for a briefing**

To get a morning briefing laid out your way, tell Claude where to look, which sections you want and what urgent means to you. Sources might be Slack, Notion and a dashboard URL. Urgent might mean any dashboard item that is red or trending down. Other sections could cover threads that mention you, relevant threads you aren't in, and this week's tasks with their blockers. These details belong in the opening prompt of a session in Cowork, the Claude workspace that queries connected tools.